When a member of a Claude Enterprise organization needs to use Projects, the public beta feature where Claude coordinates a stream of tasks as threads, check which seat they hold. **Standard** and **Chat** are examples of seat types that meet the requirement, and the one seat type that doesn't is **Lite**. To move someone off a Lite seat, open claude.ai/admin-settings/members, which is the **Organization settings > Members** page.